**Fail or continue when Claude Fable 5.2 history was edited**

A production team whose code edits earlier turns has two choices on Claude Fable 5.2. Requests can fail with 400 errors, which the team monitors. Or they can proceed without the invalidated thinking blocks, with the team watching `input_transformations` entries. Proceeding can increase output tokens, so it suits only the period until the edits are fixed. The setting is `prefix_mismatch_behavior`: `"error"` is the default and fails the request, while `"drop_block"`, sent with the `thinking-binding-controls-2026-08-01` beta header, continues.